**Keeping Claude in Chrome off across an update**

An organization on Claude Desktop on third-party (3P) that wants the Claude in Chrome browser extension to stay off should act before its devices update to 20.24353.0 or later. From that version on, leaving **Allow local MCP servers** off no longer prevents the connection. The control to turn off instead is on claude.ai, in **Organization settings** on the **Claude in Chrome** page: the **Enable for your team** switch.